**Do the per-workspace Access Transparency rules hold on AWS and Google Cloud?**

*We've offered EFS on Claude Platform for a while and are expanding to the cloud platforms. Do I need to learn different Access Transparency behavior there?*

The same workspace-level rules apply on three platforms: Claude Platform, Claude Platform on AWS, and Claude Models on Google Cloud (Anthropic managed). On each, Access Transparency, the Compliance API record of Anthropic personnel's access to your data, turns on permanently for one workspace at a time in the organization carrying your customers' traffic.

If you offer Enterprise Frontier Safeguards (EFS) to customers and notice a difference between these rules and the general Access Transparency rules, or the EFS guide's Access Transparency check, follow the workspace-level rules. They replace the others wherever the two differ.